**Q: I heard you can practice with Claude while taking Claude 101. Does that unlock in later lessons, or do I need a separate window open?**

Neither is needed. In Claude 101, the Claude Academy course on Anthropic's AI assistant, you can work with Claude right on the lesson page, and that starts with the very first lesson. The one condition is that you have to be signed in. If you aren't, Claude isn't available to you on the page, so check your sign-in first if you don't see it.

Having Claude on the page helps you work through the ideas and get more out of each lesson. You learn about Claude by working with Claude, and you see for yourself what it can do.